**The search strings from `research-start` are just first attempts that I adjust, right?**

Yes. The `research-start` skill in Anthropic's legal-clinic plugin suggests search terms for Westlaw or whatever tool the clinic uses, and it calls them starting queries to refine based on what comes back. For a habitability issue involving heat, its Westlaw example is:

```
"warranty of habitability" /s heat! & [State]
```

Its example for CourtListener is:

```
implied warranty of habitability AND (heat OR heater) AND [State]
```

In both queries, `[State]` is a placeholder for the state involved. The student runs them, reviews the results and revises from there.